**Briefing: Anthropic Sandbox Runtime**

*What it is.* Anthropic Sandbox Runtime, invoked as `srt` and published in the GitHub repository anthropics/sandbox-runtime, is a lightweight tool that limits what a process can do with files and the network. It enforces those limits at the operating-system level and does not require a container. Two mechanisms do the work: the native sandboxing primitives of the OS, and network filtering performed by proxies. Agents, local Model Context Protocol (MCP) servers, bash commands and arbitrary processes can all be run inside it.

*Status.* The runtime is a beta research preview. It was developed for Claude Code to enable safer AI agents, and it is being released as an early open source preview so that the broader ecosystem can build more secure agentic systems. Because the preview is early, its APIs and configuration formats may evolve.

*Design stance.* The project calls its philosophy secure-by-default and tailors it to common developer use cases. A process begins with minimal access, and the user deliberately opens only the holes that the job needs.

*What it controls.* The runtime has four key capabilities:

- Network restrictions decide which hosts or domains a process can reach over HTTP/HTTPS and other protocols.
- Filesystem restrictions decide which files and directories can be read or written.
- Unix socket restrictions govern access to local sockets used for inter-process communication (IPC).
- Violation monitoring, on macOS, taps into the system's sandbox violation log store to provide real-time alerts.